Installers at a solar company post from rooftops into a shared Slack channel: one asks about an inverter code, the next about a permit form. Their dispatcher wants each post to get its own separate conversation with Claude, tucked underneath it.

In the Claude Tag API (beta; Claude Enterprise organizations only), that is the `thread` reply mode, shown in claude.ai as **Start a thread session for every top-level message**. Claude starts a session in a thread under each new top-level message from a workspace member, although some messages start none.

```json
{"settings": {"reply_mode": {"type": "thread"}}}
```

The mode might not be available to the organization. It's never available in a code channel (one started from another channel), in a channel shared with another organization or across workspaces, or in a channel where Claude hasn't been used yet.